**Why would it matter where the sandbox runs? A vault secret is just an env var, so my own worker should get it too, right?**

The name suggests that, but the mechanism is different. In Claude Managed Agents (beta), an `environment_variable` vault credential gives the sandbox only an opaque placeholder. The real secret is substituted at egress, as the request leaves for an allowed host, not inside the sandbox.

That substitution requires Anthropic-managed egress. For that reason `environment_variable` credentials are not supported with self-hosted sandboxes, the `self_hosted` environment type where your worker supplies and runs the file and bash tools. If your design depends on a credential with `"type": "environment_variable"`, don't pair it with a `self_hosted` environment.